**Q: I'm new to this. We have loads of blog posts and case studies on our Webflow site. Can Claude help with those, or is it one edit at a time?**

The Webflow plugin for Claude can write and update items in bulk. The term to know is CMS collections: in Webflow, these are the databases behind repeating content such as blog posts and case studies. The plugin works on them at two levels. It can set up collections and restructure existing ones, and it can then write and update the items inside them many at a time. You state the request in plain language, and the agent acts within the roles and permissions that your Webflow workspace already has.